Repositories hosted on GitLab, Bitbucket or GitHub Enterprise got better handling in Claude Code 2.1.119 on April 23, 2026. Shorthand references written as `owner/repo#N` in output were linked to the git remote's host and no longer always to github.com. A GitLab merge-request URL, a Bitbucket pull-request URL or a GitHub Enterprise PR URL could also be passed to the `--from-pr` flag.